Avoiding "tool not found" errors in an Agent Skill comes down to a small writing habit. Wherever the Skill's instructions mention an MCP (Model Context Protocol) tool, the author puts the name of the server and a colon in front of the tool's own name. A bare `create_issue` becomes `GitHub:create_issue`, where `GitHub` is the server that provides the tool. The habit applies to every MCP tool that the Skill tells Claude to use. The result is called a fully qualified tool name, and its format is `ServerName:tool_name`.